The Summ connector, listed on the Claude marketplace, links an AI assistant to a Summ crypto tax account through named tools. Its tools for reports, tax and portfolio data are these:

```
get_tax_report
export_report
get_tax_settings
get_portfolio
get_data_issues
get_amma_statement_status
get_dividend_reinvestment
get_pending_corporate_actions
```

Beyond that group, the listing also shows two further tools, `get_plans` and `get_summ_skill`.